**Working backward from the token path to the helper configuration**

An application using Workload Identity Federation with the Claude API has `ANTHROPIC_IDENTITY_TOKEN_FILE=/var/run/secrets/anthropic.com/token` in its environment. That path splits into a directory and a file name, and whatever writes the SPIRE-issued JWT-SVID has to use both. In spiffe-helper's `helper.conf`, the directory is `cert_dir` and the file name is `jwt_svid_file_name`. The remaining lines give the SPIRE Agent socket and Anthropic's audience:

```text
agent_address = "/run/spire/sockets/agent.sock"
cert_dir      = "/var/run/secrets/anthropic.com"

jwt_svids = [{
    jwt_audience       = "https://api.anthropic.com"
    jwt_svid_file_name = "token"
}]
```